`e.api_message`, on an `anthropic.APIStatusError` from the Claude API Python SDK (latest version), contains the `error.message` of the error response. Its neighbors cover the other fields. `e.details` and `e.error_code` have values only if the response includes them.

```python
except anthropic.APIStatusError as e:
    print(e.api_message)  # error.message
    print(e.type)         # error.type
    print(e.status_code)  # HTTP status
    print(e.request_id)   # request_id
    print(e.details)      # error.details if any
    print(e.error_code)   # error.details.error_code if any
```